During code review, Aisha spots a pull request from a junior colleague. It stores the identifier of each package uploaded to Claude in a fixed-width column and validates it with a regular expression that expects a set prefix followed by a set number of characters, copied from one sample response.

Aisha asks for both to change. In the Claude API's beta Skills reference, the `id` field of a `BetaSkill` object, which Create Skill (`POST /v1/skills`) returns, is the Skill's unique identifier. A current example is `skill_01JAbcdefghijklmnopqrstuvw`, but the format and length of these IDs may change over time. A strict pattern or a tight column could therefore reject a valid ID later. The revised code saves the `id` exactly as received in a variable-length text column and does not parse or check its shape.